**Q: I'd guess that at Matillion, Claude Code mostly helped the junior developers and the seniors got little out of it. Is that what happened?**

No, Anthropic's Matillion case study described gains at both levels and called the result a multiplier effect. With Claude Code, Matillion's junior developers handled tasks that would previously have gone to senior developers. The senior developers, in turn, tackled work that only veteran technical leads could manage before. Each group moved up to a harder tier of work than it had covered earlier. The case study tied this effect to broad adoption inside the company, where eighty percent of Matillion's developers had taken up Claude Code.